The board of a neighbourhood nonprofit likes a volunteer's idea of teaching older residents to use their phones, but the treasurer has questions first. She wants to know what it will cost, where the money might come from, how learners will be kept safe, and how anyone will know that it helped. The volunteer finds Senior Digital Skills Class, a Claude marketplace plugin by Lex from SigmaStudioz. According to its listing, it comes "with learner-safety boundaries, honest funding leads, a cost sheet and pre/post outcomes." Each item lines up with one of the treasurer's questions: the cost sheet with expenses, the funding leads with sources of money, the boundaries with learner safety, and the pre/post outcomes, meaning results before and after the class, with proof of effect. The listing's "Add to Claude" button adds the plugin.